**Since I choose the task ID myself, can't I start polling the moment I send the request? Why wait for a notification?**

Polling that early risks a race. In SEP-1686, the Model Context Protocol tasks proposal created 2025-10-20, your poll could reach the receiver before it has finished creating the task. The `notifications/tasks/created` notification exists to close that gap: the receiver sends it right after creating the task, and its arrival signals that the task is ready to be queried with `tasks/get`, the method that returns a task's state. Knowing the ID in advance does not mean the task exists yet. SEP-1686 describes the experimental feature from the `2025-11-25` specification and does not track later protocol changes.